Andre's fintech team type-checks its Ruby code with Sorbet, and half the developers rely on the Solargraph language server for editor hints. Adding a dependency usually means writing type stubs by hand, and he expects the same chore for a Claude client.

The Anthropic Ruby SDK (anthropic-sdk-ruby) ships that information itself. Version 0.1.0-alpha.1, released on 2025-04-08, began bundling typing manifests with the gem release. It consistently accepted `AnyHash` types in parameter positions in Sorbet, and it added support for Solargraph generics.

One item needs care. The same alpha release switched to tagged enums in its Sorbet type definitions, and this was listed as a breaking change. Andre can start from the bundled manifests instead of home-made stubs, and he should re-run Sorbet on any code typed against earlier enum definitions.